**Q: We skipped Claude Opus 5 entirely and run Claude Opus 4.8. Can we ignore the Opus 5 migration steps when moving to Claude Fable 5.2?**

You need them. Work through the steps for moving from Claude Opus 5 to Claude Fable 5.2, with `claude-opus-4-8` as the model ID you replace. They apply because both Opus models accept `thinking: {type: "disabled"}`, forced tool choice, and the `computer_20251124` tool, among other shared traits. Where the Opus 4.8 guidance differs from the Opus 5 guidance, the Opus 4.8 guidance wins.

Also run a fresh effort sweep, meaning a test of different `effort` levels on your own evals. Don't carry over a setting you tuned for Opus 4.8. Claude Fable 5.2 supports all five levels and defaults to `high`.